**If I get a patch merged into the Anthropic SDK for Rust, am I on the hook to support it forever?**

No. Section 6 (Support and Warranties) of the Individual Contributor License Agreement v2.2, kept as CLA.md in the anthropics/anthropic-sdk-rust repository, says you are not expected to provide support for your Contributions, meaning the original work you intentionally submit to Anthropic, PBC, except to the extent you want to. It names three options: "You may provide support for free, for a fee, or not at all." You could answer questions about your patch at no cost, charge for that help, or never touch it again, and each choice fits the agreement.